An app built on the Claude Agent SDK for TypeScript can learn how long a shell command ran from `duration_ms`, available since release 0.3.334. It can find a subagent's output file from `output_file`, which covered background subagents first and has covered foreground ones too since release 0.3.331. Both fields arrive on the same message type, `task_notification`.